**Q: A colleague told me the DevRev plugin for Claude is read-only, so it can look things up in our workspace but never edit anything. Is that true?**

No, your colleague is mistaken. The DevRev plugin, available in the Claude marketplace on claude.com, can both query and update records in a DevRev workspace. Its description names four kinds of information: issues, tickets, enhancements and customer data. The tool list shows the same split between reading and writing. Alongside retrieval tools such as `get_issue`, `get_ticket` and `get_enhancement`, the plugin includes `update_issue`, `update_ticket` and `update_enhancement`, and it also has `create_issue` and `create_ticket`. Even the plugin's tagline mentions changes: "Search and update your company's knowledge graph."